**Picking the right account in a company with several AWS accounts**

A company may run many AWS accounts, but only the one that owns the bucket belongs in a registration for customer-owned storage under Enterprise Frontier Safeguards (EFS, in beta). Its ID has 12 digits and goes in quotes as a string, for example `"111122223333"`. Check it, along with every other bucket detail, before the Claude Admin API request goes out. The ID is the value of `provider_config.account_id`, and for Amazon S3 it sits beside `provider_config.type`, which is set to `aws`.